A sales operations analyst asked Claude to "review the contracts and follow up," then could not tell whether it was doing too much, because he had never said where the job ended. In Claude Cowork, where Claude acts across files, apps and connectors, the fix is to name the bounds in the prompt itself. Limits can cover files, data or actions:

```
Only the 3 most recently updated files in this folder.
Only contracts that closed in Q3.
Don't message anyone — draft only.
```

Stated limits do two jobs. They narrow what Cowork works on, and they give the analyst a clear line for spotting drift, meaning work that strays from the request. If Claude opens a Q2 contract after being told Q3 only, he can see at once that it has crossed the line.